`ant apply` is the `ant` CLI command that creates the agent for the Docker self-hosted sandbox demo in anthropics/claude-quickstarts. It reads `agents/sandbox-demo.md` in two parts. The YAML frontmatter at the top is sent as the agent's configuration, and the text below the frontmatter is sent as the system prompt. The command then records the agent's ID and version in `claude-lock.json`. The demo's one-time setup runs it from the `managed-agents/self-hosted-sandboxes/docker` directory:

```sh
ant apply .
```